**Claude's GitHub integration on Team and Enterprise plans**

The GitHub integration, which lets Claude read code from a repository you add to a chat or project, is available on every Claude plan. Team and Enterprise plans carry an extra condition: you can connect your GitHub account only while GitHub is turned on for your organization. Someone who manages the organization's settings turns it on in **Organization settings > Connectors** at https://claude.ai/admin-settings/connectors.